**When a proxy cannot tell encoded from literal**

A proxy without access to a tool's schema needs the request itself to show whether an `Mcp-Param-{Name}` header value is Base64 or literal text. Declaring the encoding in the tool definition hides that information from the proxy. It also fixes one choice per parameter, which fits badly when the same parameter sometimes needs encoding and sometimes does not. Both problems led SEP-2243 (Model Context Protocol, Streamable HTTP transport, created 2026-02-04) to mark encoded values in-band as `=?base64?{value}?=`. The discarded option is called implicit encoding, and its sample annotation was `"x-mcp-header-encoding": "base64"`.